Sampling can miss a duplicated case or a truncated prompt when the faulty item is not among those drawn. For mechanical defects in the cases of a Claude API eval, namely duplicates, skew, truncation and broken rows, no sample is needed: a short script can load every case and report on all of them at low cost, however large the set is. This exhaustive scripted pass is known as tier 1, the programmatic checks of a case-set audit.